A property management company is building an agent that files repair orders, and the office manager wants to sign off on every action before it happens. The agent runs on Claude Managed Agents, which is in beta on Amazon Bedrock.

The fitting control is the `always_ask` permission policy, under which each tool call waits for approval. A toolset can hold a policy at two levels: its `default_config.permission_policy`, and the per-tool entries in its `configs`. Because an entry's policy overrides the toolset's, the developer sets this value at both levels:

```json
{"type": "always_ask"}
```

It goes on the toolset's `default_config.permission_policy` and on each `configs` entry that names another policy. Since the repair agent is new, both settings belong in the request that creates it.